Taking over a solar installer's quoting assistant, a new operator wonders whether the defaults for agent-scripted background jobs can stay as they are. The server runs self-hosted Claude Managed Agents, where these jobs come from dynamic workflows (in beta): an agent writes a script that starts many agents, and the server runs it in the background.

Three situations call for an adjustment:

- One task's spending on model requests has to be limited. Set session budgets and lower the workflow settings.
- Background work has to be stopped. End the workflow run.
- Code that an agent wrote is not allowed to run outside a sandbox. Turn the feature off.

The feature is on by default. Keep it on if the organization accepts agent-written code that runs outside a sandbox.